**Q: I administer Claude Code for a large company. Finance wants model spend split by version, and we use more than one cloud. Is there a setting that lets me control where each model version goes?**

Yes, `modelOverrides` is built for that. It maps an Anthropic model ID to a provider-specific string, which lets an enterprise administrator route each model version to a chosen target. On Amazon Bedrock the target is an inference profile ARN, on Google Cloud's Agent Platform it is a version name, and on Microsoft Foundry it is a deployment name. Administrators typically do this for governance, cost allocation, or regional routing, so giving each version its own Bedrock inference profile fits your cost-splitting goal.